**I'm building an internal viewer that shows engineers what context the model is working from. A transcript has four summary blocks. Merge them or pick one?**

Pick the final one. Threshold compaction on the Claude Messages API (beta `compact-2026-01-12`) can run several times during a long conversation, returning a `compaction` block at the start of the assistant response each time. The last of these blocks reflects the final state of the prompt, because its generated summary replaces the content before it. The API ignores all content blocks ahead of a `compaction` block, and that covers the three older ones in your transcript.

Skip any block whose `content` is `null`, since the API ignores it. Summaries can include confidential values, so keep them away from end users.